# Worked example: citing the Colorado AI Act from a stale watch list

Suppose a lawyer using the AI Governance plugin (`ai-governance-legal`, from Anthropic's claude-for-legal repository) asks on September 10, 2026 when the Colorado AI Act takes effect. Suppose also that nobody has updated `references/currency-watch.md`, the plugin's AI Governance Currency Watch. The file's instructions lead a skill through these steps.

**Step 1: Check the date.** The skill looks first at the last-verified date, 2026-05-10. That is 123 days back, which exceeds the file's 90-day limit, so the file is stale.

**Step 2: Say so.** The file prescribes the wording: "The currency watch was last verified [date] — [N] months ago. I'm using it as a checklist of areas to search, not as a source of current status." Here the date is 2026-05-10 and N is 4.

**Step 3: Read the entry as a lead.** As of May 2026, the file said that SB 25B-004 had postponed the effective date of SB 24-205, the Colorado AI Act, to June 30, 2026. It also listed a pending ADMT Framework rewrite that would push the date to January 2027. In this scenario June 30 has already passed, and the entry cannot show whether the rewrite went through.

**Step 4: Attach the note.** When the skill cites either date, it should note that AI law is moving fast and that the date may have changed since its training. It names a place to verify, which for Colorado is the Colorado Attorney General (https://coag.gov), and it points to `references/currency-watch.md` for the live list.